**Q: My understanding is that if we pay severance, we normally get a signed release in return. Does the termination-review skill treat it that way?**

Yes, as the usual case. Step 4 of the `termination-review` skill, in the employment-legal plugin of Anthropic's claude-for-legal repository, covers severance and release. It says a release is usually required when severance is paid, because the severance is the consideration for it.

The step starts from the standard severance practice recorded in the plugin's configuration file:

```
~/.claude/plugins/config/claude-for-legal/employment-legal/CLAUDE.md
```

Against that practice, Claude asks whether severance is being offered, whether the amount follows a formula or is discretionary, and whether a release is required.